OWT's development framework is the foundation of the Claude Code solution at Medgate, a European telemedicine provider. OWT, the consulting firm that partnered with Medgate on its pilot, has a framework that integrates AI at every stage of development. That coverage begins with requirements definition and runs through testing and deployment, according to Anthropic's case study.